**Is it safe to start the previous self-hosted Claude Managed Agents release straight from its saved files and patch the security settings once it's up?**

Edit the files first and start the release second. The old release's files can bring back two things: access that you have since removed, and an earlier signing key. Repeat those changes in the files before the old release starts.

The key matters a great deal with workload authorization grants (beta). Your server uses it to sign the grant, a short-lived JWT that identifies an agent and is traded for an OAuth access token. Whoever holds the signing key can sign as any agent, and a leaked key works until every authorization server drops it.